**Q: I'm new to the Claude API and came across something called the computer toolset. What is it, and what name am I supposed to give it?**

You don't give it one. The computer toolset in the beta Messages API (`POST /v1/messages`) is a single entry in the `tools[]` array that declares the whole computer tool family. Its object type is `BetaComputerToolset20260801`, and you identify it with `type: "computer_toolset_20260801"`. The entry carries no `name` field, so the smallest declaration has just one key:

```json
{"type": "computer_toolset_20260801"}
```

That differs from the single computer tool, such as version `computer_20251124`, whose definition requires `name: "computer"`. When you move from the single tool to the toolset, drop the `name`.